# Five misconceptions about Claude API user profiles

User profiles are how Anthropic tells apart the Claude API traffic of your end customers, meaning the customers who use Claude through your product or platform. Several beliefs about them are wrong.

**"Our users never see the name Claude, so their requests aren't counted as ours."** Branding makes no difference. Every request is tied to the organization that calls the API, and requests from a product that hides the Claude name still arrive under your organization.

**"We would have to tell Anthropic who our customers are."** Neither creating nor using a user profile requires you to share identifying information about an end customer.

**"Every organization on the Claude API has to set these up."** The need depends on who the requests are for. An organization where only the company itself uses Claude can do without user profiles.

**"Zero data retention work has to wait until everything else is done."** An extra step applies if you offer end customers zero data retention (ZDR) in promptable offerings on certain models. You accept terms covering their traffic, then check which end customers are eligible and split your traffic into workspaces. Although it is listed last, you may begin it while profile creation and request checks are still in progress.

**"Anthropic's programs are out of reach for someone who uses Claude through our platform."** An end customer may want to use an Anthropic program, such as the Cyber Verification Program, through your platform. In that case you send them a link to the Verification Portal.